`title`, `display_name` and `description` are the text fields of `ToolPermissionContext` meant for a permission UI built on the Python Agent SDK.

```python
title: str | None = None
display_name: str | None = None
description: str | None = None
```

`title` is the full permission prompt sentence, such as `Claude wants to read foo.txt`, and should be the primary prompt text when present. `display_name` is a short noun phrase for the tool action, such as `Read file`, suitable for button labels. `description` is a human-readable subtitle for the UI.